`OTEL_LOGS_EXPORTER`, `OTEL_METRICS_EXPORTER`, and `OTEL_TRACES_EXPORTER` are OpenTelemetry exporter selectors. In Claude Code v2.1.282 or later, the `env` key in project and local settings can set them only to `none`. Those files also can't set `OTEL_EXPORTER_PROMETHEUS_HOST`, `OTEL_EXPORTER_PROMETHEUS_PORT`, or any `OTEL_EXPORTER_OTLP_*` variable whose name ends in `_ENDPOINT`, `_HEADERS`, `_PROTOCOL`, `_CERTIFICATE`, `_CLIENT_KEY`, or `_INSECURE`. Both generic and per-signal forms are covered, for example `OTEL_EXPORTER_OTLP_ENDPOINT` and `OTEL_EXPORTER_OTLP_METRICS_HEADERS`.